At an accounting firm, a C# assistant reconciles ledgers by starting a job on another system, and that job takes minutes. Meanwhile Claude receives none of the turn's quick lookup results, because they are held until the slowest call returns.

Async tools on the Claude Messages API remove that hold-up. The application replies to the reconciliation call at once with a running result and sends the outcome in a second `tool_result` later. The C# SDK needs three pieces:

- A client that retries 10 times, so a brief overload doesn't end the loop while the job runs: `AnthropicClient client = new() { MaxRetries = 10 };`
- The wait tool, which Claude calls when it has nothing else to do until a result arrives: `new WaitTool20261101 { MaxWaitSeconds = 600 }`, placed in a `List<ToolUnion>`.
- The running marker: `Status = ToolResultBlockParamStatus.Running`, set on the `ToolResultBlockParam` that first answers the call.